The Zoom Cobrowse SDK API reference in the partner-built Zoom plugin, held in Anthropic's knowledge-work-plugins repository, carries a warning about scopes. It notes that scope names are defined per operation and that operations frequently use granular scope names. For that reason it directs developers to check the Zoom API Hub operation page for the exact scopes before implementation.